**What the harness-integrity gate leaves to the allowlist**

The harness-integrity gate, a hash check in the eval scaffold used by `/claude-api hillclimb` on Claude-powered apps, detects changes and should not be counted as a second security boundary. Outside its view are `node_modules/`, the interpreter version, SDK versions and every file absent from `harness_paths`. It also has no power over an agent that can already write wherever the user can. Restraining such an agent is the job of the narrow allowlist entry covering the eval runner command.